Faint gray words have started to appear inside a mobile developer's prompt box after Claude answers. They match the first item in the list of follow-ups shown above the box, and he wants to know what they are and how to accept them quickly.

Those words are ghost text, dim text displayed in the box, and they come from the next-steps plugin in the anthropics/claude-plugins-community repository. Besides listing up to three suggestions above the input box, next-steps shows its top suggestion as the box's ghost text. Pressing Tab takes it.

If the first suggestion is `run the tests you just wrote`, that phrase also appears dimly in the box, and Tab accepts it. Only the top suggestion gets this treatment; the others are chosen with `2`, `3` or a click. The plugin never submits a prompt, so he still presses Enter.